**Q: I run a small online shop, and half my inbox is "where's my order" or "please cancel it." Could a Claude agent handle those, or would it only send generic replies?**

It can handle them through tool use, the Claude API feature that lets Claude take actions and retrieve information through tools you define. A Claude customer service agent can use tools to look up customer information, retrieve order details, and cancel orders on behalf of the customer.

With client-side tools, Claude specifies which tool to use and with what arguments, and your application performs the operation. Live data then becomes part of Claude's responses, which gives customers a more personalized and efficient experience. Anthropic's [tool use: customer service agent recipe](https://platform.claude.com/cookbook/tool-use-customer-service-agent) outlines the approach.